Dmitri writes automated tests for a scheduling agent built on the Claude API with Claude Sonnet 5.5. He wants a test to fail loudly whenever someone's code changes an earlier message and then resends Claude's old reasoning.

The setting for this is `thinking.block_binding.prefix_mismatch_behavior` with the value `"error"`, a beta option that needs the `thinking-binding-controls-2026-08-01` header. On Claude Sonnet 5.5 a thinking block belongs to the conversation prefix that produced it, meaning the system prompt, the `tools` array and the earlier messages. With `"error"`, the API rejects a request that replays a block whose prefix has changed. In the Python SDK:

```python
betas = ["thinking-binding-controls-2026-08-01"]
strict_thinking = {
    "type": "adaptive",
    "display": "summarized",
    "block_binding": {"prefix_mismatch_behavior": "error"},
}
```

He passes `thinking=strict_thinking` and `betas=betas` to `client.beta.messages.create`, and the test catches `anthropic.BadRequestError`. Accounts created on or after August 31, 2026 already return a 400 by default. The other value, `"drop_block"`, discards the block instead.